Marcus, a hobbyist game developer, saw a demo he liked and wants to recreate it. A finished result tells him little; he needs to know what the author typed and which model answered.

For entries in claude-code-playground, Anthropic DevRel's GitHub repository of Claude Code setups, skills and demos, the place to look is the heading "How it was built". The entry README template asks authors for four items there:

- **Model:** the model or models used.
- **Prompt(s):** the exact prompts, written inline or kept in a `prompts/` folder.
- **Transcript:** a link to the session transcript if it can be shared, and otherwise a reason why not.
- **Iterations:** what was tried, what did not work and what was changed.

Entries come as-is, with no guarantee they still work, so Marcus may find that an example has broken as Claude Code, the Claude API and the models change.